**Q: I use a screen reader all the time. How do I make Claude Code always start in its accessible text mode, whichever terminal I open?**

Add the `axScreenReader` key to your user settings file:

```json
{
  "axScreenReader": true
}
```

That turns on screen reader mode, in which Claude Code prints plain, labeled lines instead of its visual interface, for every session on the machine. The setting applies in any terminal, including the VS Code integrated terminal.

It has to be the user settings file. Claude Code ignores this key in a project's `.claude/settings.json` and `.claude/settings.local.json`. Also note that a `CLAUDE_AX_SCREEN_READER` environment variable set to `0` keeps the mode off even when the setting is `true`.